Oluwaseun is writing a small HTTP wrapper for his startup's admin tooling and has to decide which Anthropic-specific headers his function for listing telemetry destinations should expose, and which of them to mark as mandatory.

List Telemetry Destinations, the Claude API's beta organization endpoint `GET /v1/organizations/telemetry_destinations`, documents two headers, and both are optional. `anthropic-version` is a string. `anthropic-beta` is an array of AnthropicBeta values. His wrapper can therefore model the first as an optional string and the second as an optional list.

The reference example for `api.anthropic.com` sends `anthropic-version` and no `anthropic-beta`, and it authenticates with a bearer token:

```bash
curl https://api.anthropic.com/v1/organizations/telemetry_destinations \
    -H 'anthropic-version: 2026-10-21' \
    -H "Authorization: Bearer $ANTHROPIC_API_KEY"
```